**Q: I'm new to managing Claude Tag with Terraform. When I read a Slack workspace's settings, is there any way to see where each value was set?**

There is, in the read-only `sources` block of the Anthropic Terraform provider's `anthropic_beta_claude_tag_slack_workspace` data source. For each setting, it names the settings level that the value in `settings` comes from, such as the workspace itself or the organization's Slack defaults. The block has six members, one per setting: `enabled`, `environment_id`, `guest_policy`, `instructions`, `model` and `reply_mode`.

Setting `include_inherited = true` makes `settings` hold what applies in the workspace once the organization's Slack defaults are taken into account, and every member of `sources` then names a level. When it is `false` or left out, `settings` holds what the workspace itself stores.